Cleaning up an agent session too early can remove what a reviewer needs for an open Safety Case (flagged activity sent to your team in the Enterprise Frontier Safeguards beta). Deletion takes the session's events with it permanently, which is why Anthropic recommends holding on to the session until your response is sent. Even an intact session may not show the flagged content, as its events don't capture all of Claude's input and output, so read through all of it. Both cautions apply to Claude Managed Agents sessions.